**A grade in my eval's `report.html` looks off. How do I see what the Claude app actually did on that case?** The report came from the `/claude-api build-eval` workflow.

It depends on which form of the report you have. In the full viewer, open the Transcripts tab and click into the case. It shows the whole exchange, including the system prompt, every tool call and its result, and the model's response, alongside the grade and the judge's reasoning. That lets you compare what happened with why it was scored that way. In the lite report, each per-case row links to that case's trace file, so follow the link and read the exchange there.